Two squads at a music-streaming service call Claude on Amazon Bedrock, one to write playlist blurbs and one to tag moods. They share a helper that turns on experimental features with a request header, and it does the job for only one squad.

On Amazon Bedrock, the place for Claude beta names depends on which API is called. The blurb squad uses Claude in Amazon Bedrock (`bedrock-mantle` endpoints), which takes the names in the `anthropic-beta` header. The tagging squad uses the InvokeModel API, which looks in the request body instead of a header. There the names go in an `anthropic_beta` array:

```json
"anthropic_beta": ["feature1", "feature2"]
```

Each element holds exactly one name. The body key has an underscore, while the header has a hyphen. The names themselves match across platforms, though not every platform accepts every beta.